**`Only one of allowed_domains or blocked_domains may be set.`**

`Only one of allowed_domains or blocked_domains may be set.` is text included in a 400 `invalid_request_error` from Claude Managed Agents (beta header `managed-agents-2026-04-01`). It means that a single `web_search` or `web_fetch` entry in the agent toolset's `configs` carries both domain lists. Remove one of them to fix the request. This Python entry triggers the error:

```python
{
    "name": "web_fetch",
    "allowed_domains": ["example.com"],
    "blocked_domains": ["ads.example.com"],
}
```